To authenticate a lookup of a user's Workspace membership in the Claude API, the example request sends the API key as a bearer token. The key is held in the variable `$ANTHROPIC_API_KEY` and placed after the word `Bearer`, giving the header `Authorization: Bearer $ANTHROPIC_API_KEY`. This is how the example call to Get Workspace Member, `GET /v1/organizations/workspaces/{workspace_id}/members/{user_id}`, presents its credential.